# Troubleshooting: editing and updating design systems in Claude Desktop on 3P

A design system is the folder of brand files that Claude follows for designs and slides in Claude Desktop on third-party (3P). Asking Claude to change one requires version 20.10192.0 or later.

**Claude changed my design system, but my folder looks the same.**
That is expected. Claude edits the copy that Claude Desktop keeps and leaves the folder you added untouched, whether you ask in a chat, a task, or a Code session that runs on the computer.

**Claude's changes disappeared.**
Clicking **Update** in the **⋯** menu on the row in **Settings > Design systems** and choosing the original folder again replaces Claude's changes with the folder's files. The same menu holds **Set as your default** and **Remove**.

**Claude asks every time my task saves.**
In **Manual** mode, Claude asks before the task first saves to the design system. From version 20.24353.0, it also asks at each later save until you choose **Allow for this task**.

**Claude saved in a chat without asking.**
In a chat, Claude saves without asking. The exception is a design system that you added before version 20.10192.0: for those, Claude asks before every save, chats included.

**I can't update or remove a design system.**
Look at its label in Settings. **Org default** or **Organization** means that it belongs to your organization, and users can't update or remove those. You can still choose your own default, or request a particular design system when you ask for a design or a deck.

**My admin added a design system to the organization's list, and I don't see it.**
Restart Claude Desktop. A changed list of organization design systems reaches users after a restart.